Raising the output token limit partway through a tool-calling loop is a plain field assignment in Go. The beta tool runner in the Claude API's Go SDK, which executes the tools Claude requests and tracks the conversation, makes its request parameters directly writable. Change a value after one `NextMessage(ctx)` call returns and before the following one, and the upcoming request to the API uses it. The field to write to is `runner.Params`:

```go
// Between calls to runner.NextMessage(ctx):
runner.Params.MaxTokens = 2048
```